`Origin: anthropic.Origin{}` assigns a value in Go source, yet the Anthropic Go SDK treats that request field as omitted and writes nothing for it. Request fields in the SDK use the `omitzero` semantics of the Go 1.24+ `encoding/json` package, under which a zero-valued struct is left out of the JSON. `param.IsOmitted(any)` lets code confirm the presence of any `omitzero` field. The types below are illustrative.

```go
p := anthropic.ExampleParams{
	ID:     "id_xxx",
	Origin: anthropic.Origin{}, // zero value, considered omitted
}
```